A chess-coaching site gets two feature requests. Advanced players want to read why Claude preferred one line over another. Casual players only want a sign of life while Claude is thinking about a position, before any tool runs. The developer first reaches for progress updates, but these are short notes written between tool calls, and they aren't reasoning. Their beta Messages API setting (`thinking.display` set to `"updates"`, with the `thinking-display-updates-2026-08-18` beta) leaves reasoning blocks empty. Claude Platform has a better fit for each request. To show the reasoning too, show a summary of the thinking. To put up a status line while Claude thinks, use thinking titles. Progress updates remain the choice for a status line across a run of tool calls, such as repeated lookups in a game database.